Kenji wants to propose a change to the Model Context Protocol (MCP), but his topic has no Working Group of its own. Every proposal (SEP) needs a sponsoring group, so he thinks he is stuck.

MCP SEP-3398 (Release Cycle Updates, accepted 2026-10-14) offers a second sponsor: the Core Maintainer group. Its sponsorship is the direct path for three kinds of proposal:

- process changes,
- proposals that span multiple groups,
- topics without an established Working Group.

Kenji's idea fits the third case, so he should seek sponsorship from the Core Maintainer group. The route does not lower the bar. Relevant Working Groups are still consulted so that domain feedback is preserved, and his SEP faces the same review and acceptance requirements as one that a Working Group sponsors.